Switching a call over to `client.beta.messages.create()` is only part of enabling a beta feature in the Anthropic Python SDK. The request must also say which feature it wants, and it does so with that feature's beta header. If the feature is context editing, the header value is `context-management-2025-06-27`. The field that holds the header in the message request is `betas`.

```python
response = client.beta.messages.create(
    betas=["context-management-2025-06-27"],  # context editing
    model="claude-opus-5-6",
    max_tokens=1024,
    messages=[{"role": "user", "content": "Hello, Claude"}],
)
```